**Restoring Claude Code's configuration from the backup it found**

To recover after Claude Code reports that `~/.claude.json` is corrupted, read the output before editing anything. When a backup is found, the output tells you three things: the damaged file was saved as `~/.claude/backups/.claude.json.corrupted.<timestamp>`, the backup is a named `.claude.json.backup.<timestamp>` file, and a ready-made command will copy that backup into place. Windows users run the command in PowerShell, and everyone else runs it in their terminal. The command to look for is the line containing `cp -f`.